**Telling Claude Desktop which model an alias stands for**

Marek's platform team runs a gateway that exposes Claude under in-house names such as "team-default". Claude Desktop can't tell which model sits behind that name, and Marek wants the alias treated like the real model.

Claude Desktop v4.29.0 (2026-10-27) let an entry in the managed `inferenceModels` key set `behavesAs`. The value names the Claude model behind a Model ID that the app cannot identify, such as a gateway alias. The ID then gets that model's effort levels and limits. Marek adds `behavesAs` to the alias's entry.

He should warn his developers about one side effect first. Once any entry sets `behavesAs`, sessions that Claude Desktop starts no longer read a person's own `modelPicker` setting from Claude Code's settings.